`stop`, a `threading.Event` in this Python example, is how an application signals its background work to end when it uses async tools on the Claude Messages API. The slow work behind a call answered as `"running"` should halt when the event is set, child processes included. It also needs a time limit so that every call ends. This stand-in runs for 10 seconds unless stopped:

```python
import threading

stop = threading.Event()

def run_tests(package):
    if stop.wait(timeout=10):
        raise RuntimeError("The test run was stopped.")
    return f"Output of the tests of {package}:\n227 passed, 1 failed (test_login)"
```